When someone at a plant asks "should we bid this job" or "can we quote this," or wants to know "what's missing from this RFQ?", the Claude for Manufacturing plugin has a skill intended for that moment. The same applies to announcements such as "an RFQ came in" and to requests such as "read this inquiry," where an RFQ is a customer's request for quotation. All five phrases are named as cues for using the customer-inquiry-intake skill.